On the account settings page of a video-game modding hub, a logged-in member will soon find a way to attach a Claude account as another login. The developer's first draft is an ordinary anchor tag reading "Connect Claude".

Sign in with Claude treats this as a case that changes the first step of the flow, where the back end redirects the browser to `https://auth.claude.com/oauth/authorize`. When the user is already logged in to your product and is adding Claude as a login, the flow starts from a form, not a link. The developer therefore replaces the anchor with a form on the settings page.

The flow ends with the back end validating the ID token and creating or linking an account, and here it links Claude to the member's existing one. Sign in with Claude is in beta, and its behavior can change during that period.